**After compacting, I kept the last few messages and inserted a summary. Should those be included in my "spent so far" number?**

Leave both out. For the Claude API's task budgets (beta, header `task-budgets-2026-03-13`, on supported models such as `claude-sonnet-5-6`), you set `task_budget.remaining` to `total` minus the tokens spent before your client-side compaction. That spent figure is the usage of every message you've removed from the history so far, across all compactions, and nothing more. The messages you retained and the summary you wrote are still in the request, and the server counts those tokens itself. Adding them to your figure would charge them twice and hand Claude a smaller budget than it really has. A simple test: if the text is in the `messages` you're about to send, it stays out of the tally.